`pdf-processing` is a sample Agent Skill (a package of instructions and resources for Claude) whose YAML frontmatter shows how to write discovery information:

```yaml
---
name: pdf-processing
description: Extract text and tables from PDF files, fill forms, merge documents. Use when working with PDF files or when the user mentions PDFs, forms, or document extraction.
---
```

The first sentence of the `description` lists the Skill's abilities: extraction, form filling and merging. The second sentence, which opens with "Use when", gives the situations in which the Skill applies. Claude matches requests against this text, so both halves are required.